**Q: I've got survey stats and interview notes on the same problem. My understanding is that Anthropic's research-synthesis skill wants them stated together in one finding. Is that right?**

A: Yes. The `synthesize-research` skill in Anthropic's product-management plugin recommends presenting combined evidence, meaning a quantitative figure paired with the qualitative explanation behind it. The pattern it gives reads: "47% of surveyed users report difficulty with X (survey), and interviews reveal this is because Y (qualitative finding)." The 47%, X and Y stand in for whatever your own research found. In that wording the survey supplies the share of users who have the difficulty, the interviews supply the reason, and each half is labeled with the kind of evidence it rests on.